**Q: I'm new to the asset-comps workflow in the anthropics/life-sciences repo. What happens in Phase 3, and how does it decide the layout of the report?**

Phase 3 is the synthesis phase, defined in `asset-comps/references/03-synthesis.md`. It turns the research findings into a competitive map for the subject asset, meaning the drug being analyzed. The map's organizational framework follows how the disease is treated, and there are three choices. Line of therapy is used for chronic diseases with escalation, patient segment for oncology with biomarkers, and mechanism class for rare diseases with multiple approaches. Claude is instructed to determine the framework from the indication after reading the findings and before writing the map.